**Claude Fable 5.2: four breaking changes from Claude Fable 5.1**

Claude Fable 5.2 brings four changes that can break Messages API code written for Claude Fable 5.1:

1. Failing the prefix check, which catches edits to earlier turns, returns a 400 error.
2. Claude Fable 5.1 can't read thinking blocks that Claude Fable 5.2 produced.
3. The earlier computer use tool, `computer_20251124`, returns a 400 error on every platform except Amazon Bedrock.
4. With the advisor tool (beta), a Claude Fable 5.2 executor, the model that consults the advisor, accepts only Claude Fable 5.2 or Claude Mythos 5.2 as its advisor.